Up to what point is a model's knowledge at its broadest and most dependable? That date is called the reliable knowledge cutoff, and for Claude Sonnet 5.6 (`claude-sonnet-5-6`) it falls in October 2026. It is listed separately from the training data cutoff, although for this model the two entries name the same month and year.